**Removing `/etc/claude-desktop-ssh/settings.json`**

`/etc/claude-desktop-ssh/settings.json` is the file that gives a Linux SSH host a shorter no-connection time limit for Claude Desktop remote sessions, after which the remote server and its Claude Code engines stop. Deleting it turns that shorter limit off. Run this command as root on the host:

```bash
rm -f /etc/claude-desktop-ssh/settings.json
```

The standard stop after 30 days with no connection from Claude Desktop is separate from this file.